The finance team at a furniture retailer wants Claude to use their forecasting tool server, and nobody else in the company has a use for it. The admin, Devon, is about to add it from the organization-wide list of connectors.

Where Devon adds it decides its reach. In Claude Tag, adding an MCP server from the **Claude's connectors** tab turns it on in every workspace and channel, unless the server's host is already listed on that tab. The forecasting host is new, so it would be on everywhere.

Two routes give narrower reach. Devon can add the server to a new bundle, so it reaches the places where that bundle applies. He can also connect it for one workspace or channel: on that place's page, he clicks **Add** under **Claude's access** and selects **Connector**.